A game-modding assistant in Python gives Claude a `write_file` tool for saving config files. The developer checks that `path` and `contents` are both present and both strings, then writes to disk. A teammate points out that `../../notes.txt` passes that check too.

Schema validation is not path validation. A tool's `input_schema` in the Claude API describes the shape of its arguments, and matching that shape says nothing about where a path leads. The `path` that the model supplies is untrusted output, so it must be confined to a project root before the tool writes.

```python
from pathlib import Path

ROOT = Path.cwd().resolve()

def write_file(path, contents):
    target = (ROOT / path).resolve()
    if not target.is_relative_to(ROOT):
        raise PermissionError("path is outside the project root")
    target.write_text(contents)
```

With `eager_input_streaming: True`, the server no longer validates tool input, so the assistant performs both checks itself: schema and path.